**Q: How should I model a customer who uses Claude internally with EFS but also serves it to their own customers? One profile, or one for each downstream company?**

Use two user profiles, and keep a record of which serves which purpose.

- **Internal use:** These requests go through a workspace with Enterprise Frontier Safeguards (EFS) on. They use a profile that was set up through the EFS onboarding steps solely for this internal traffic.
- **Their own customers:** These requests go through the workspace without EFS and use the second profile.

All of the downstream customers count collectively as a single customer without EFS. The second profile therefore follows the rules for such a customer: it stays unmarked, and its traffic never passes through the workspace with EFS on.